A developer on a real-estate listings site has written her own interfaces to describe what she sends to Claude and what comes back. They are incomplete, and she keeps switching to a browser tab to look up what each field means.

The Anthropic TypeScript SDK makes those interfaces unnecessary, since it includes TypeScript definitions for all request parameters and response fields. `Anthropic.MessageCreateParams` types the request, and `Anthropic.Message` types the response:

```typescript
const client = new Anthropic();

const params: Anthropic.MessageCreateParams = {
  max_tokens: 1024,
  messages: [{ role: "user", content: "Describe a two-bedroom loft." }],
  model: "claude-opus-5-6"
};
const message: Anthropic.Message = await client.messages.create(params);
```

The lookups are covered as well. Every method, request parameter and response field is documented in docstrings, which are documentation comments that most modern editors display when she hovers over a name.